Ten tools give Claude its control over Brave Browser in one marketplace extension. Five have "tab" in their names: `get_current_tab`, `list_tabs`, `close_tab`, `switch_to_tab` and `reload_tab`. The remaining five are `open_url`, `go_back`, `go_forward`, `execute_javascript` and `get_page_content`. All ten belong to Brave (AppleScript), which is listed in the Claude marketplace on claude.com.